Ahead of an internal review, Grace, a compliance officer at a health plan, asks her Claude admin to show her where the company's healthcare setting lives and where she can find the agreement that goes with it.

The place to look is Admin settings, under Data and privacy. The HIPAA configuration for a Claude organization appears there, alongside links to the Business Associate Agreement (BAA) and the guide. The admin can open that page with Grace to see the configuration shown as enabled and follow both links.

Those items match the parts of Claude's self-serve HIPAA flow, in which an eligible admin reviews and accepts the BAA, downloads the implementation guide, and enables the configuration, which can't be turned off. The flow exists in Claude Enterprise and the Claude Platform (API). For which features are covered, Grace needs the lists in the Help Center and the API docs.